A literal API key pasted into a Go file is something to remove during code review of a Claude Managed Agents project, because keys should not be hardcoded. The Anthropic Go SDK does keep `option.WithAPIKey` for programs that have to inject one specific key, but that is the exception. On a development machine, the better choice is to let the client pick up credentials from the environment through the argument-free `anthropic.NewClient()`:

```go
client := anthropic.NewClient()
```